**Returning an image to a tool call made from code**

*New here. My charting tool produces an image. If Claude calls it from a script through programmatic tool calling, can I send the picture back in the result?*

You can't. Programmatic tool calling is the Claude API feature in which code that Claude runs in a code execution container (tool version `code_execution_20260120` or later) invokes your tools. Each `tool_result` answering such a call needs its `content` to be either a plain string or `text` blocks. The API rejects image blocks, document blocks and every other content block type there.

A string result looks like this:

```json
{
  "type": "tool_result",
  "tool_use_id": "toolu_01",
  "content": "[{\"customer_id\": \"C1\", \"revenue\": 45000}]"
}
```